**Q: Why doesn't the Tab Context text mark which tab is `(current)`? Should my executor add that marker when it builds the footer?**

Your executor shouldn't build the footer at all. In Claude's browser use tool (`browser_toolset_20260801`), you send a structured `browser_state` block describing the tabs. When the result also contains text, the API appends the footer after a blank line:

```text
Tab Context:
- Executed on tab_id: tab-1
- Available tabs:
  • tab_id tab-1: "Documentation" (https://example.com/docs)
  • tab_id tab-2: "Pricing" (https://example.com/pricing)
```

The footer's tab lines give ID, title and URL with no `(current)` marker; that marker appears in `list_tabs` output. The `Executed on` line names the tab where the call ran, taken from the call's `tab_id` input when there is one and from the active tab otherwise.